Marcus is setting up a Zoom app for a small law school clinic and has to decide which permissions to request. The app will let students replay practice interviews now, and a later version may also clear out old ones.

Zoom expresses these permissions as scopes. The Zoom plugin's REST API recordings reference, in Anthropic's knowledge-work-plugins repository on GitHub, lists two required scopes for Zoom cloud recordings. `recording:read` is for viewing or downloading recordings, and `recording:write` is for deleting them.

The replay feature views and downloads files, so it calls for `recording:read`. Once Marcus adds cleanup through a request such as `DELETE /meetings/{meetingId}/recordings`, which deletes a meeting's recordings, the app will need `recording:write` as well.